# Titles and tags in the Claude Agent SDK

A session in the Claude Agent SDK is a conversation stored as a transcript on disk. The Python package (`claude-agent-sdk` v0.1.51 and later) offers two labels for organizing sessions: a title names one conversation, and a tag places it in a category.

**Titles.** An auto-generated summary is enough for a quick glance, but users often want a real name. `rename_session(session_id, title, directory=...)` appends a title entry to the transcript. On the following read, `list_sessions()` exposes it as `custom_title`, and the `summary` field displays the custom title as well.

**Tags.** `tag_session(session_id, tag, directory=...)` attaches one string whose meaning the product decides. Typical values are "archived", "needs-review" and "favorite". Supplying `None` in place of the string removes the tag.

```python
from claude_agent_sdk import list_sessions, rename_session, tag_session

rename_session(sid, "Haiku corner", directory=DEMO_DIR)
tag_session(sid, "favorite", directory=DEMO_DIR)
tag_session(sid, None, directory=DEMO_DIR)  # clears the tag
```

In this code `sid` is a stored session's ID and `DEMO_DIR` is its project directory.

**The single-value limit.** A session's tag is one value, so it can't be a list of labels. A product that tracks two axes, for instance a status and a category, has two options. It can pack both into one string and split them when reading:

```python
tag_session(sid, "review:urgent", directory=DEMO_DIR)

for s in list_sessions(directory=DEMO_DIR):
    first, _, second = (s.tag or "").partition(":")
    print(s.custom_title or s.summary, first, second)
```

Alternatively, it can hold the richer state in its own database, with `session_id` as the key.